Tomasz, a bioinformatician, has Claude Code hand parts of a long analysis to helper agents. His connection is slow, and some helpers are treated as stuck after ten quiet minutes. He wants to give them twenty.

Those helpers are subagents, and their stall timeout comes from the environment variable `CLAUDE_ASYNC_AGENT_STALL_TIMEOUT_MS`. The value is in milliseconds, with a default of `600000` (10 minutes). He doubles it before launching:

```bash
export CLAUDE_ASYNC_AGENT_STALL_TIMEOUT_MS="1200000"
claude
```

On Claude Code v2.1.286 or later, the same timeout covers workflow agents as well. The default isn't always ten minutes: if Tomasz raises `CLAUDE_STREAM_IDLE_TIMEOUT_MS` while the stream watchdog is on, the default stall timeout rises with it.